**Why a nonprofit's Claude rollout starts with a written policy**

A nonprofit that has Claude seats can find itself in an uneven position: some seats go unused while some staff rely on personal AI accounts that the organization can't see. Training and use cases help, but Claude Academy's tutorial on data handling and AI use policy for nonprofits puts another step ahead of them. The organization first writes down how to use AI safely at work and what the guardrails are.

The tutorial covers Team and Enterprise plans and is written for Team, with callouts where Enterprise differs. It works toward three results:

1. A written answer to the question "how is my data used by Claude?", linked to public pages that the executive director, board or legal counsel can check for themselves.
2. A one-page AI use policy that leadership has signed.
3. An invitation to the organization's Claude account for every staff member, along with an explanation of what the policy allows and what it doesn't. AI use then moves off personal accounts and onto the account that the admin governs.

The intended reader is the admin in charge of the organization's Claude settings, who holds the Owner or Primary Owner role. A person whose role appears as Admin under Organization settings > Members should work through it together with an Owner.

The policy does not start from nothing. Most of what staff give Claude, such as the spreadsheets, documents and notes they handle every day, already falls under rules the organization has today. The new category is conversation history: what staff asked and what Claude answered. The data questions therefore concentrate there, on whether that history trains models, who can see it, how long and where it's kept, and what changes when other tools are connected.